To begin scanning for vulnerabilities in Claude Code, a user installs a plugin and then runs it, using two commands in this order:

```
/plugin
/claude-security
```

Through `/plugin`, the user installs `claude-security` from the official Anthropic marketplace, and `/claude-security` runs it afterward. Anthropic gave these steps on Jul 22, 2026 for the beta of its Claude Security plugin.